**Q: I want to mark one Jira ticket as blocking another via the API. My understanding is that link types can include custom ones, so I should look them up first. Yes?**

Custom types do exist, and `GET /rest/api/3/issueLinkType` shows what is available. The jira-api skill in Anthropic's claude-tag-plugins repository names `Blocks`, `Cloners`, `Duplicate` and `Relates`, along with custom types.

Create the link in Jira Cloud with `POST /rest/api/3/issueLink`. The body names the type and identifies the two issues by key as `inwardIssue` and `outwardIssue`. It also shows a comment, where `<ADF>` means Atlassian Document Format, Jira's JSON tree for rich text. The shape is:

```
{"type":{"name":"Blocks"},"inwardIssue":{"key"},"outwardIssue":{"key"},"comment":{"body":<ADF>}}
```

`GET/DELETE /rest/api/3/issueLink/{id}` reads or removes one link.